**Do I need a different Homebrew command to get the `ant` CLI on the new Claude API version?**

I use Anthropic's `ant` command-line tool in a few scripts and assumed a major release would mean a new way to install it. Which version gets me API version `2026-10-21`?

**Answer:** You want `ant` 2.0.0, the first CLI release that uses Claude API version `2026-10-21`. The Homebrew command has not changed, and neither have the release downloads, so keep using whichever of those you use now. The install route that does change is `go install`, where the module path gains `/v2`. While upgrading, also make the code changes that the new CLI version needs, and test your scripts before release.